# The Message Batches API can overshoot a spend limit slightly

The Message Batches API runs Claude Messages requests asynchronously with high throughput and concurrent processing. One side effect concerns the spend limit configured for a Workspace in the Claude Console: batches might go slightly over it. For batch work, the configured amount is therefore not a guaranteed exact stopping point.